**Q: I'm writing a switch statement over the status of a session thread in Managed Agents on the Claude API. Which values do I have to handle?**

There are four. The beta type `BetaManagedAgentsSessionThreadStatus`, which represents a session thread's status, is defined as one of these strings:

```
BetaManagedAgentsSessionThreadStatus = "running" or "idle" or "rescheduling" or "terminated"
```

Your switch therefore needs cases for `"running"`, `"idle"`, `"rescheduling"` and `"terminated"`. Each value is a single lowercase word, so match them exactly as written. The type belongs to the threads part of the Claude API's beta sessions API, alongside endpoints such as Get Session Thread (`GET /v1/sessions/{session_id}/threads/{thread_id}`).